**Ever since I set a custom classifier model, auto mode has been denying one action after another. I figured it would fall back to the default if my provider didn't have that model. Doesn't it?**

It doesn't in this case. If your provider can't serve the model in `CLAUDE_CODE_AUTO_MODE_MODEL`, no model checks your actions. The checks fail, and Claude Code denies each action that it sends for a check.

You have two fixes: change the variable to the full ID of a model your provider does serve, or remove the variable. The default classifier model takes over in other situations, such as a model policy excluding your choice, but not when the provider can't serve it. The variable requires Claude Code v2.1.302 or later.